**Is there a way to validate one of my organization's external keys from Rust, or does the Anthropic SDK only let me look it up?**

There is a dedicated method for it. The Anthropic Rust SDK (anthropic-sdk-rust) has `validate` on the beta group `client.beta().organization().external_keys()`:

```rust
// params is an ExternalKeyValidateParams
client.beta().organization().external_keys().validate(params).await
```

The method takes `ExternalKeyValidateParams` and sends `POST /v1/organizations/external_keys/{external_key_id}/validate`, so it acts on one external key identified by its ID. Awaiting it returns `ExternalKeyValidateResponse`.

Looking a key up is a separate call. `retrieve(ExternalKeyRetrieveParams)` sends `GET /v1/organizations/external_keys/{external_key_id}` and returns a `BetaExternalKey`, whereas validation uses POST and has its own response type.